`"type": "file"` marks a session resource in Claude Managed Agents (beta) as an uploaded file to be mounted in the sandbox, the place where the agent reads and processes it. Such a resource points to the upload by its `file_id`, so the data has to go through the Files API first and be mounted second. Amazon Bedrock is the exception: sessions there receive files without the Files API. In Python, the resource looks like this:

```python
{"type": "file", "file_id": file.id, "mount_path": "/data.csv"}
```